To decide what gets fixed after translation, the Claude Code Migration Kit relies on the build's own diagnostics, not on anyone's judgment. A single scripted build of the whole project produces the errors, and Claude, working in a workflow, parses them into tab-separated rows with four fields: file, module, error code and message. Those rows are split into per-module slices and sorted from the leaves of the dependency map up to its root. The resulting error list serves directly as the work queue. Anthropic's kit calls this single build the survey build, and `prompts/05-survey-build.md` is the prompt that directs it.